**Q: Devs are asking for fast mode in the Code tab. Is it a weaker model? How do I give it to them?**

Fast mode meant faster output at the same model quality, for a higher price. Claude Desktop v20.10192.0 (2026-12-29) added it to the Code tab for third-party (3P) deployments.

Administrators offered it model by model, by setting `supportsFastMode` on models in `inferenceModels`, the organization's model list. The flag belonged only on models for which your provider had fast mode. That could be on the Claude API, on a gateway, or on Vertex AI, where it was limited to some models and regions. Confirm that your provider has it for a given model before you set the flag.